Twelve veterinary clinics share one inventory assistant, and asking which clinic is lowest on flea treatment feels slow. The developer's trace shows the cause: Claude requests one clinic's stock, reads the answer, requests the next, and repeats twelve times.

This workload suits batch processing with loops, a pattern of programmatic tool calling on the Claude API. A supported model such as Claude Opus 5.6 writes a single script that runs in a code execution container and awaits the stock tool once per clinic. Twelve model round trips become one, and in general N become 1. The application still supplies a result whenever the script pauses for a tool call.

To enable it, list the code execution tool at version `code_execution_20260120` or later, and add this field to the stock tool's definition:

```json
"allowed_callers": ["code_execution_20260120"]
```

Claude Haiku 4.5 accepts that tool version but doesn't support programmatic tool calling.